A developer on a warehouse-inventory assistant pastes bare email addresses into a Google Cloud organization policy, reruns Terraform seconds later, and wonders what went wrong. He is letting Anthropic reach a bucket for customer-owned storage, the part of Enterprise Frontier Safeguards (EFS, in beta) that keeps a Claude workspace's Sealed Safety Data in the customer's cloud account.

With domain-restricted sharing on, several details matter. Each address needs `serviceAccount:` in front:

```text
serviceAccount:anthropic-efs-ingest@anthropic-storage-us.iam.gserviceaccount.com
```

Each constraint that applies to the project has to be changed. `constraints/iam.managed.allowedPolicyMembers` lists single accounts, so all the required ones go there: Anthropic's seven EFS service accounts and the project's Cloud Storage service agent. `constraints/iam.allowedPolicyMemberDomains` lists whole organizations only and needs different handling.

Timing matters too. A policy change can take up to 15 minutes to take effect, so he should allow that long before applying again.